Grant writer Amara is preparing a proposal for a community garden nonprofit. Her question needs both the organization's own records and outside information, and she suspects that a single search would cover only one side of it.

Claude's Research capability addresses this kind of question. Research conducts multiple searches rather than one, and it runs them across two places: the user's connected internal data and the web. Internal data counts only once it is connected; the Google Workspace integration, for example, gives Claude access to Google mail, calendar and documents. Anthropic's on-demand webinar "Claude for Work: Unlocking the power of Claude with research and the Google Workspace integration" lists how Claude uses Research in this way among the things that attendees learn, so Amara can watch that session to see the capability explained.